**One Terraform configuration with MCP servers, a vault, a skill, a memory store and a custom tool**

A developer who wants to see an agent defined in Terraform alongside MCP servers, a vault, a skill, a memory store, and a custom tool can find all five in a single Claude Managed Agents configuration. Running it takes a profile or API key for the workspace where the resources will go. In the Anthropic Terraform provider's repository, anthropics/terraform-provider-anthropic, this configuration is the `coding-agent` example.